**Q: When compaction fires on Claude Haiku 5.5, there's a summary and then a reply. If the context was over 100,000 tokens, do both get the long context price?**

Not automatically. With compaction at a token threshold on the Messages API, the summary and the reply are priced separately, each according to the size of its own prompt. The summary is written from the full prompt that reached the trigger, so on Claude Haiku 5.5 it gets long context prices if that prompt exceeds 100,000 tokens. The reply's rate depends only on the prompt it was generated from. When estimating cost, check the two prompt sizes independently instead of applying one rate to the whole request.